An engineer about to create a key on Claude Platform should first list the APIs the code will use. If the list holds APIs that call Claude, such as Messages, Files, or Managed Agents, the key to create is a Developer API key. If it holds the Admin API, the Compliance API, or another API for managing and reporting on the organization, the key to create is an Admin API key, which has no ability to call Claude.